**STS, IAM, and AWS CloudFormation in `allowed_hosts`**

Identity services such as STS and IAM, along with AWS CloudFormation, must not appear in the `allowed_hosts` of an `aws_credentials` or `gcp_access_token` entry on Claude Code's self-hosted Agent Proxy. These entries let sessions make calls as the proxy's own cloud identity, which could yield cloud credentials that work outside the proxy. The exclusion applies with or without `SELF_HOSTED_AGENT_PROXY_BLOCK_DANGEROUS_CLOUD_CALLS`, the environment variable that turns on best-effort blocks for dangerous cloud calls.